A genealogy app asks remote archives for scanned parish records, and some archives refuse the request. To report a refusal, the developer fills in both the new progress field and the old error flag, set to `false` because nothing crashed. The Messages API answers with a 400 `invalid_request_error` before it calls Claude:

```text
`status` and `is_error` cannot be sent together
```

The progress field, `status`, belongs to async tools. One `tool_result` block can't carry both fields, and the value of the flag makes no difference: `is_error: false` counts as sending it. For the refused request, the block keeps `status`, sets it to `"failed"` and omits `is_error` entirely. Its `content` can't be empty and must be text only, so a line such as "The archive refused the request" completes the fix.